Every Monday morning, Kwame compiles a competitor price roundup for his bicycle parts store. He wants an agent to do it on a timer, and he wants proof that it works without waiting for Monday.

For recurring work, the launch-your-agent skill creates a Claude Managed Agents scheduled deployment, which runs the agent on a cron schedule. The settings live in `deployment.json`, and the launch call is:

```
POST /v1/deployments
```

The skill then tests the deployment with a manual `/run`, which covers Kwame's second wish.

A schedule is one of three answers to the interview question of when an agent runs. The other two are an on-demand session and a run triggered by the founder's app. Kwame's job follows a clock, so "recurring" is his answer, and it shows on the Deployment card of the overview page.